**Q: Claude Code plugin with MCP and LSP servers. Which config fields expand path variables?**

It depends on the server type. References to `${CLAUDE_PLUGIN_ROOT}` (the installed plugin's path), `${CLAUDE_PLUGIN_DATA}` (its persistent data directory), and `${CLAUDE_PROJECT_DIR}` (the project root) resolve in these fields:

| Server type | Fields where `${...}` resolves |
| :- | :- |
| MCP `stdio` | `command`, `args`, `env` |
| MCP `http`, `sse`, `ws` | `url`, `headers`, `headersHelper` |
| LSP | `command`, `args`, `env`, `workspaceFolder` |

MCP `stdio` servers and LSP servers additionally receive `CLAUDE_PLUGIN_ROOT`, `CLAUDE_PLUGIN_DATA`, and `CLAUDE_PROJECT_DIR` in their process environment. That export isn't applicable to MCP `http`, `sse`, and `ws` servers. A `stdio` server can point at a bundled file like this:

```json
"args": ["${CLAUDE_PLUGIN_ROOT}/server.js"]
```